**Q: If I hit Escape to close a file pane while Claude is still replying in a Cowork task, do I kill the reply? We run Claude Desktop in a third-party (3P) deployment.**

Not with the first press. Claude Desktop v4.4212.0 (2026-10-29) added, for 3P deployments, Escape as a way to close a side pane of a chat or Cowork task, such as a file pane or a connector pane. It works when focus is in the pane, and focus then returns to whatever opened the pane. While Claude is replying, Escape in a pane closes the pane. A second Escape stops the reply, so press the key once if you only want the pane gone.